**How to write and check read rules for Anthropic Sandbox Runtime (srt) on Linux**

1. **Start from the default.** Anthropic Sandbox Runtime (srt) allows reads everywhere, and `denyRead: []` denies nothing. Add what to hide, such as `denyRead: ["~/.ssh"]` for SSH keys.
2. **Re-allow inside broad denies.** `allowRead` takes precedence over `denyRead`, so a region can be closed and a carve-out (a re-allowed path) reopened, as in `denyRead: ["/Users"], allowRead: ["."]`, which leaves only the workspace readable under `/Users`.
3. **Do not put `/` in both lists.** The root deny expands into the root's children and the allow covers them all, so nothing is denied.
4. **Name a denied file exactly to lift it.** Entries match by name, not by target. Only an `allowRead` for that same file cancels the deny; a symlink to it does not, and a link planted at an allowed path cannot reopen a denied one.
5. **Check `allowRead` entries that are symlinks.** Each is bound at its own name, and the target's path stays hidden. A `denyRead` or credential mask at, inside or covering the target wins, and the name disappears from the sandbox. The denied directory being carved into, its ancestors and entries that deny nothing are not overlaps.
6. **Confirm that denied paths can be inspected.** An unsearchable parent or dead network mount makes srt hide the deepest inspectable directory above the entry, taking with it carve-outs named or resolving beneath it. When only `/` is left, the deny goes unenforced, and the wrap logs the entry and reason under `SRT_DEBUG`.